# Decision Guide: How Should a CAISey Question End?

The Claude for Financial Advisors plugin from Anthropic tells Claude, in providers/cais/ask-caisey.md, how to close each question sent to CAISey, CAIS's assistant. Most questions end with an identity request, which asks CAISey to state whom its answer concerns. The choice depends on the subject.

**Does the question name no household?** It carries no identity request and opens a thread of its own. Three questions fall here. The first asks for a fund's redemption terms: how often it redeems or repurchases, the notice period, any gate or limit, and the next window with its notice deadline. The second is "Which of my clients hold a position in {fund}?", where `{fund}` is the fund's name. It says "my clients" and never "families", since CAISey has taken the latter as a question about the fund alone. The third is an education question, such as "What is an interval fund, and how do its repurchase windows work?"

**Is it an opening question about a household?** End with these exact words: "Please name the household you are answering about, and if more than one household matches, list them instead of answering."

**Is the subject of the opening question an account?** Use the other version: "Please name the household and the account you are answering about, and if more than one account matches, list them instead of answering."

**Is it a follow-up?** Only "Please name the household you are answering about." is needed.

**Is it a household question with no ready-made template?** The identity request still comes last. Claude writes "For {household}, please give", with the subject in place of `{household}`, lists each field of the schema in plain words in the order it received them, and then adds the request.